**How to finish Claude Academy's "Claude Code in action" course**

These steps cover the second half of "Claude Code in action", the Claude Academy course on Claude Code, from its automation lessons through to the end.

1. Work through the section "Automate repeat work". Start with "Scheduled tasks and headless", then continue to "GitHub Actions and Code Review". Those two lessons are the whole section.

2. Move on to "Verify and share", the last teaching section. It likewise contains two lessons. "Trust it: Verifying unsupervised runs" is listed first and "Plugins" second.

3. After "Plugins", open the course quiz. Claude Academy lists it at 3 minutes. It is labeled "Quiz 1 of 1", which means there is no second quiz to look for elsewhere in the course.

4. Continue to the completion badge, which is the item that comes up next after the quiz.

From the start of "Automate repeat work" you therefore have four lessons left, then the quiz, then the badge. If you are on the quiz page and want to step back, the previous lesson is "Plugins".